**What is the "Pinelabs one" listing I keep seeing in the Claude plugin marketplace?**

That listing is Pine Labs One, a connector that links Claude to a merchant's authenticated Pine Labs account. The marketplace spells the name "Pinelabs one", while its description uses "Pine Labs One". Once it is added to Claude, a merchant can use it to view transactions, settlements, stores, POS (point-of-sale) support and PineAI workflows from their Pine Labs One merchant account. It is built around that account: the merchant signs in, and Claude works with the data belonging to it.